We're rolling out AI agents across the company and I'm trying to get my bearings. Is there anything on Claude Marketplace about securing or governing AI itself?

Four partner listings on Claude Marketplace mention it. Cyera's listing says it secures your agents "from the data layer up." Doppel is listed as an agentic social engineering defense platform that stops phishing against your people and AI agents before it becomes a breach. Runlayer's listing says it discovers, secures, and manages AI clients across the enterprise. According to its listing, Tines 3B is for building, deploying, and operationalizing AI software securely, with enterprise-wide visibility and control. Each summary reflects how the listing describes the product.